**`CLAUDE_RUNNER_FETCH_SERVER_PROGRESS_CAP_MS`**

`CLAUDE_RUNNER_FETCH_SERVER_PROGRESS_CAP_MS` (default `600000`) sets how many milliseconds, per attempt, a git fetch on the Claude Code self-hosted runner may wait for its first data while the git server's own progress numbers keep rising, as when the server prepares the pack for a large repository. `0` or `off` turns the wait off, and such a fetch is then cut off after two minutes without data. Any other whole number is clamped to between `120000` and `1800000`. It requires v2.1.295 or later; self-hosted environments are in public beta on Team and Enterprise plans.